Will a long answer that arrives over three requests be charged as output more than once? No. When a turn is resumed with the Claude API's beta Resumable Messages feature, no output is counted twice in the usage field `output_tokens`. A developer does pay for the output of two models in one case, which arises when text was refused and a different model begins that text again.